Clio focuses all of its insights on broad, aggregate patterns when Anthropic uses it for research or to analyze how its products are used in aggregate. In those uses, Clio never analyzes the behavior of any specific individual or customer. The statement applies to these two purposes. Anthropic has a different version of Clio for improving safety systems, and its results can be linked back to individual accounts.